**Three needs behind a Claude reminder assistant**

Building a reminder system on Claude raises three needs, according to Claude Academy's Vertex AI course: Claude has to find out the present date and time, date arithmetic needs a tool because the course describes Claude as imperfect at adding durations to dates, and something must set the reminder. The Python example answers each need with a tool, which is a function Claude can ask the application to run. In that order, the tools are `get_current_datetime`, `add_duration_to_datetime` and `set_reminder`.